Imagine an agent loop on the Claude API that streams a strict tool call, runs the tool, and appends the response to the next request. Both of the last steps need a guard, since the call's block may still be open and its input truncated. When building the follow-up request, leave out any block that never closed. When deciding whether to run the tool, look at why the response stopped and go ahead only if the stop reason is `tool_use`.